**Should `type` be `s3` in `provider_config`? And whose account ID goes in?**

The value is `aws`, even though the bucket lives in Amazon S3. When you register an External Storage (Anthropic's record of your bucket) for customer-owned storage in Enterprise Frontier Safeguards (EFS, in beta), `provider_config` is the object that identifies the bucket. It has four fields:

```json
{
  "type": "aws",
  "account_id": "111122223333",
  "bucket_name": "acme-claude-retention",
  "region": "us-east-1"
}
```

For `account_id`, give the 12-digit ID of whichever AWS account owns the bucket. The `bucket_name` field holds the bucket's globally unique name, and `region` is the AWS region where the bucket sits, chosen from the regions that Anthropic supports.